**Normalization rules behind `manifest_version`**

The Claude Enterprise Plugins API builds `manifest_version` from a plugin's declared `version` by dropping one leading `v` or `V`, which turns `"v1.4.0"` into `"1.4.0"`. The result is `null` in these cases: what remains does not start with a digit (as with `"latest"`), there are more than 64 characters, or a character falls outside ASCII letters, digits, `.`, `+`, and `-`. A plugin version can also read `null` because its `version` was not recorded. The API never refuses an upload over its `version`, and `manifest_version` is not unique.